# Briefing: easily confused values in the HubSpot CRM API

Several HubSpot objects expose two similar-looking values. The API reference of the hubspot plugin in anthropics/claude-tag-plugins states which one applies in each case.

**Stage `id` or `label`.** A pipeline stage has `id`, `label`, `displayOrder` and `metadata`. Records take the `id`, written into `dealstage` on a deal or `hs_pipeline_stage` on a ticket. The `metadata` is `{probability}` for deals and `{ticketState}`, with the value `OPEN` or `CLOSED`, for tickets.

**Owner `id` or `userId`.** Owners are users who can own records. `GET /crm/v3/owners/{id}` fetches one owner and can look up by either value through `idProperty`, which is `id` by default or `userId`. Only the owner `id` is written into `hubspot_owner_id`.

**One direction or the other.** Built-in association type IDs are directional, so `contact_to_company` is not `company_to_contact`. A stale or misremembered ID silently links the wrong records, and the account may have custom labels of its own. When in doubt, the plugin recommends reading IDs live from `GET /crm/v4/associations/{from}/{to}/labels`.

**Property `type` or `fieldType`.** These draw on separate lists. `type` allows `string`, `number`, `date`, `datetime`, `enumeration`, `bool` and `phone_number`. `fieldType` allows `text`, `textarea`, `number`, `date`, `select`, `radio`, `checkbox`, `booleancheckbox`, `file`, `html`, `phonenumber` and `calculation_equation`. The phone value has an underscore only as a `type`.

**`objectTypeId` or `fullyQualifiedName`.** Here either value works. A custom object schema, read under `/crm-object-schemas/v3/schemas`, has an `objectTypeId` of the form `2-<n>` and a `fullyQualifiedName` of the form `p_<name>`. Once the schema is defined, its records are reached at `/crm/v3/objects/{objectTypeId}` or `/crm/v3/objects/p_{name}`.